**Tasks that shouldn't be left disconnected**

Many tasks in a Claude Desktop SSH session keep running on the remote machine after you close your laptop or quit the app, but some steps can fail once Desktop is gone. Before disconnecting, think about what the task will do. Stay connected if it calls a connector from your Claude account, because those calls are usually routed through Desktop, or if it launches a workflow, because a newly started one can fail without Desktop connected.